**My MCP App embeds our website, and it loaded in Claude during testing once I allowed it. So after we publish, it just loads for everyone, right?**

No, the rule changes at publication. While you test your MCP server as a custom connector in Claude (added by its URL), a website embedded in the MCP App loads only after you allow it, and only where embedded sites are available for custom connectors. After publication in the Connectors directory, two conditions must both hold: your directory listing is Verified, and the listing allows the website's origin. If either is missing, the embedded website doesn't load, even though it displayed for you during testing.